SEP-1302, a Model Context Protocol (MCP) governance proposal created on 2025-08-05 and now in Final status, formally defined Working Groups (WGs), which produce deliverables, and Interest Groups (IGs), which hold discussions. It placed questions such as "flag potential overlap with other IG's" in the templates used to request a new group. These questions were meant to keep boundaries between groups clear and to let community moderators and maintainers decide centrally what the right layers of abstraction are. The SEP is kept as a historical record of the accepted design, so later changes are not reflected in it.